Priya, a data engineer, is prototyping a chatbot that answers questions about tech companies, and she has no article collection of her own to search. The Claude Cookbook tutorial "How to build a RAG system using Claude and MongoDB" (published March 6, 2024) supplies one. RAG means that Claude answers from documents retrieved from a database, and this Python notebook takes its documents from Parquet files of the Hugging Face tech-news-embeddings dataset.

Only file 0000 is active by default:

```python
parquet_files = [
    "https://huggingface.co/api/datasets/AIatMongoDB/tech-news-embeddings/parquet/default/train/0000.parquet",
    # "https://huggingface.co/api/datasets/AIatMongoDB/tech-news-embeddings/parquet/default/train/0001.parquet",
]
```

The list in the notebook continues with commented-out URLs through `0005.parquet`. To load more data, Priya removes the `#` from any of files 0001 to 0005. Each Parquet file holds approximately 45,000 data points.